**Q: I just started contracting for clients in the United States and the tax forms are new to me. Does the Basic Docs plugin for Claude cover them?**

A: It has a component for this situation, `basicdocs-freelancer-us`, which handles IRS forms for a freelancer or contractor paid by US clients. The Claude marketplace listing names four forms: the W-9, the W-8BEN, the SS-4 for an employer identification number, and the 1040-ES for estimated tax. The component explains what each form asks and fills it. Basic Docs as a whole is not legal advice and hands nothing in, according to its listing.